**Why does my update call fail when I try to swap credentials on a live Claude Managed Agents session? I'm sending a new `vault_ids` value.**

The request is rejected by design. `vault_ids`, the session's references to MCP credentials, is a create-only field: it can be set when the session is created and never through an update. Any update request that sets it is refused.

Drop `vault_ids` from the update if you also want to change something editable, such as `title`, `metadata`, or the session-local `agent.tools` and `agent.mcp_servers`. Being able to override `agent.mcp_servers` doesn't extend to the vaults. If the work needs different vaults, create a new session and supply the right `vault_ids` at that point.